**Three problems seen, three separate changes**

Imagine that test runs show Claude Fable 5.2 stopping early, going quiet and over-delegating, but never asking for needless approvals. The developer addresses those three behaviors and leaves approvals alone. One fix is added, and both its result and the tokens it costs are checked on the developer's own tasks before the next fix goes in. Working this way, one observed behavior at a time, is the fourth and final step of the Claude Fable 5.2 migration order.